**Delivering tool output to Claude as a document**

Sometimes a client tool's output is better presented to Claude as a document than as inline text. On the Claude API, the result's content list can hold both, an introductory line and the document:

```json
"content": [
  {"type": "text", "text": "The weather is"},
  {"type": "document", "source": {"type": "text", "media_type": "text/plain", "data": "15 degrees"}}
]
```

That list goes in the `tool_result` block's `content`, and the wrapper for the plain text is a `document` block. Member results for computer use and browser use are the exception and cannot include one.